**The medication dosing block without web search**

The medication dosing block is Anthropic's `<medical_guidance>` system prompt text for questions about children's over-the-counter doses, and it includes a fallback for when the product label is out of reach. The versions for Claude Fable 5.2, Claude Opus 5.6 and Claude Sonnet 5.6 share this sentence:

```text
If web search is not available or Claude can't find the label, Claude doesn't give a number from memory and instead points the person to the label's dosing chart, a pharmacist, or the child's doctor.
```